**Q: Our interviews turned up a somewhat different problem than the one we started with. I take it the solution should now be designed around the new one?**

That's right, according to Anthropic's guide "The Founder's Playbook: Building an AI-Native Startup." It calls the design of the final solution concept an important reality checkpoint in the Idea stage. The test is whether the design addresses the problem that the validation process revealed, and not the problem you originally assumed going in. The guide has founders use Claude to develop and challenge the concept from every angle, with questions such as: What are the gaps? What alternatives exist? What would have to be true for this solution to work at scale?